From 24 hours down to 1 hour, a 96% reduction: that is how Anthropic's customer story describes the change in Google Apps Script task processing time after Claude Code was adopted. The company in question, Japanese cloud integrator Classmethod, singled out this environment, abbreviated GAS, saying that "The implementation accuracy is particularly excellent in GAS."